**New to this: if I need to change Claude's instructions mid-chat, couldn't I just put them in the next user message? What does a system message in the middle get me?**

Text in a user turn is ordinary user text. A mid-conversation system message, which is a `{"role": "system"}` entry appended to `messages` in the Claude Messages API, is applied as a system instruction instead.

You also keep your prompt cache. Because you append the message rather than edit the top-level `system` field, the cached prefix (the opening part of the prompt reused across requests) is unchanged, and the next request still reads it from cache. Both benefits come on models that support the feature, for example `claude-opus-5-6` or `claude-haiku-5-5`.